Someone pastes a 32-character hex string into a team chat with the words "this broke again", and the on-call developer has no idea which of the company's many Sentry projects it came from. The project-level event path needs a project slug he doesn't have. The Sentry API reference that ships with the sentry-api skill in Anthropic's claude-tag-plugins repository gives an organization-level lookup for this case:

```
GET /api/0/organizations/{org}/eventids/{event_id}/
```

This endpoint resolves an event ID to its project and its issue, and it needs only the organization slug and the ID itself. Once the project is known, he can fetch the full payload from `GET /api/0/projects/{org}/{project}/events/{event_id}/`, or open the issue the event belongs to.